If a company presents non-GAAP measures, as is common in earnings releases, it should label them clearly and reconcile them to GAAP. Restructuring charges either get separate presentation when material or sit in operating expenses with disclosure in the notes. Stock-based compensation goes inside the functional expense categories (R&D, S&M, G&A), while its total is disclosed in the notes. All three points come from the income statement presentation considerations in the financial-statements skill, part of the finance plugin in Anthropic's anthropics/knowledge-work-plugins repository.